Every Friday, a Python script for a board-game design studio should boil down the week's rules discussion with Claude. The designer has the messages and needs the call that condenses them.

On-demand compaction, in beta on the Claude API, does this through the Python SDK's beta client:

```python
import anthropic
from anthropic.types.beta import BetaMessageParam

client = anthropic.Anthropic()

history: list[BetaMessageParam] = [
    {"role": "user", "content": "Help me balance the trading phase."},
    {"role": "assistant", "content": "Limit each player to two trades per round."},
]

response = client.beta.messages.create(
    model="claude-opus-5-6",
    max_tokens=16000,
    betas=["compact-2026-09-04"],
    messages=history,
    compaction={"type": "summarize"},
)
print(response.stop_reason)
```

The `betas` argument supplies the required header, and `compaction` asks for a summary in place of a reply. `BetaMessageParam` types the history list. The limit of 16000 covers the entire call, thinking included. A returned summary has the stop reason `"compaction"`.